**Allow network egress** and **Allow plugin-listed web requests** are toggles in **Organization settings > Capabilities**. In a HIPAA organization, an Owner turns on both and accepts the notices to let Claude Science (beta) plugins look things up on research sites such as UniProt. Claude can then send data to those sites. The two settings also apply outside Claude Science.